An IT administrator, Samuel, must sign off on every protocol change that touches his company's AI tooling. He hears that three features are being retired and asks whether the change opens any new holes, especially around the one that carries server log messages. The features are Roots, Sampling and Logging in the Model Context Protocol (MCP).

SEP-2577, the MCP proposal created on 2026-04-14, judged the deprecation a net positive for security and stated that it introduces no new security concerns. The largest gains come from Sampling, which creates attack surface for prompt injection and data exfiltration, and Roots, which exposes client filesystem information to servers. Logging, declared through `ServerCapabilities.logging`, has minimal security implications of its own, but removing it simplifies the protocol surface area. Samuel records the proposal's assessment in his change log and approves tracking it as a routine migration.